Whether a key is enough for an organization management request on Claude Platform depends on the endpoint. Neither a Console Admin API key (`sk-ant-admin...`) nor an organization-scoped personal or service account key works for service accounts, federation issuers or federation rules. By default, neither works for sensitive actions in a Claude Console organization, such as inviting a member. Those Admin API calls need an `org:admin` access token sent as `authorization: Bearer`. Where keys are accepted, send them in `x-api-key` or in `authorization: Bearer`.